Nineteen tools make up the full list that Taplio provides in its LinkedIn plugin for Claude. Thirteen of them deal with drafts or media. The remaining six are `get_analytics_overview` and `get_post_analytics`, then `get_post` and `list_posts`, and finally `get_me` and `search_inspiration`. The complete list appears on the Taplio page of the Claude marketplace.